Yusuf runs a small game studio with many repositories on GitHub. He wants Claude to fix a menu bug in one of them from the browser, and he asks what keeps Claude from reaching the others.

Claude Code on the web, the Anthropic feature now known as cloud sessions, handles Git interactions through a secure proxy service, an intermediary that those interactions pass through. According to Anthropic's announcement of October 20, 2025, this proxy ensures that Claude can only access authorized repositories.

Anthropic says the arrangement helps keep a user's code and credentials protected throughout the entire workflow. By that description, if Yusuf has authorized only the repository with the menu bug, that is the one Claude can access, and its Git work on the fix goes through the proxy service.